**`spellcheck` in Claude Code managed settings**

Managed settings are an organization's settings for its Claude Code users, and `spellcheck` can go in any one of the organization's managed settings sources:

```json
{
  "spellcheck": { "enabled": true }
}
```

With this in place, spell checking, which underlines misspelled words in the prompt input, is on for every user who receives those settings, and those users can't turn it off. Underlines still depend on aspell, hunspell, or ispell being installed on the `PATH`.